**A careful operator asks:** "My Claude Managed Agents coordinator has dynamic workflows enabled and a run in progress. I figured I could shield the run by aiming `user.interrupt` at the primary thread's ID rather than sending it bare. Does that work?"

**Expert reply:** That won't shield it. With dynamic workflows on, an interrupt whose `session_thread_id` names the primary thread handles open workflow runs and their threads exactly as an interrupt with no `session_thread_id` does. As far as open runs are concerned, the two forms are equivalent, so choosing the targeted form buys the run no protection. What happens to the run is decided by the interrupt rules for dynamic workflows in both cases. Managed Agents multiagent sessions are a beta feature.